Before adding her own resend logic to a PHP car-rental chatbot, a developer wants to know which failures are already being repeated for her, so that she doesn't handle the same ones twice.

The Anthropic PHP SDK retries a fixed set of failures automatically, up to two times by default:

- connection errors
- timeouts
- 408 Request Timeout
- 409 Conflict
- 429 Too Many Requests
- 5xx server errors

The status code does not always have the last word. When a response from the Claude API carries an `x-should-retry` header with the value `true` or `false`, the SDK obeys the header instead of the status. A 503 marked `x-should-retry: false` is therefore not sent again, even though 5xx errors are on the list. To change how many retries happen, she sets the `maxRetries` request option on the client or on one call.